**Our internal wiki says Claude Code prints "Self-signed certificate detected" behind our proxy, but I see "SSL certificate verification failed" instead. Is the wiki wrong?**

It describes an older version. Before Claude Code v2.1.361, the `SELF_SIGNED_CERT_IN_CHAIN` error started with `Unable to connect to API: Self-signed certificate detected`. It now starts with `Unable to connect to API: SSL certificate verification failed (SELF_SIGNED_CERT_IN_CHAIN)`.

An earlier change matters too if colleagues run old builds. Before v2.1.273, the messages for both `UNABLE_TO_GET_ISSUER_CERT_LOCALLY` and `SELF_SIGNED_CERT_IN_CHAIN` stopped at `Check your proxy or corporate SSL certificates`. Those versions showed neither the OpenSSL code nor the hint about `NODE_EXTRA_CA_CERTS`, the variable that points Claude Code at a CA bundle.